**Q: If I leave `max_items` off `anthropic_beta_claude_tag_slack_workspaces`, I get every workspace, right?**

Right. In the Anthropic Terraform provider (public beta), `max_items` is an optional number that sets the maximum number of items this data source fetches. When it is unset, all items are fetched. Setting it to 0 has the same effect: zero means fetch everything, not fetch nothing. To cap the list of Claude Tag Slack workspaces, give it a limit:

```hcl
data "anthropic_beta_claude_tag_slack_workspaces" "some" {
  max_items = 10
}
```

With that configuration the read-only `items` list holds at most 10 workspaces.